**The change box on the Claude's memory page**

The **Claude's memory** page in Claude Desktop 20.10192.0 or later on third-party (3P) includes a box where users describe what should change in their memory notes. Claude then adds, edits, or deletes notes to match. Making such a change sends data off the device: Claude Desktop passes the list of notes, along with the notes that Claude reads, to the organization's inference provider. The page opens from **Settings > Your Claude** where the configuration turns on the Claude tab.